Which of the agent's actions went straight through, which needed a person, and which were refused? The owner of a small record label asks this about the agent that tidies its release catalogue. The developer's first idea is to infer the answer from missing results.

In Claude Managed Agents the verdict is written on the call itself. Both `agent.tool_use` (built-in tools) and `agent.mcp_tool_use` (MCP tools) carry `evaluated_permission`, whose value is `allow`, `ask` or `deny`. These events usually include an `evaluation` field too, so code should cope with its absence.

This Python snippet tallies events that were parsed from JSON into dicts:

```python
from collections import Counter

def tally(events):
    return Counter(
        event["evaluated_permission"]
        for event in events
        if event["type"] in ("agent.tool_use", "agent.mcp_tool_use")
    )
```

A tool call that paused for approval is approved or denied by sending `user.tool_confirmation`.